`SessionKeepAliveSeconds` is a field of the Amazon Redshift Data API's `ExecuteStatement` and `BatchExecuteStatement` actions that opens a reusable session. The response then carries a `SessionId`. As the redshift-api skill in Anthropic's claude-tag-plugins repository explains, later calls passing that `SessionId` reuse the connection, so temp tables and settings such as `SET search_path` and `SET statement_timeout` persist. Those later calls may omit the connection fields, because the session implies them.

```json
{"ClusterIdentifier": "my-cluster", "Database": "dev", "DbUser": "me",
 "Sql": "CREATE TEMP TABLE tmp AS SELECT 1", "SessionKeepAliveSeconds": 300}
```